To give the people in a role's groups full admin access in Claude Enterprise while keeping them under the rest of that role's limits, an admin goes to Organization settings > Roles and opens the role's Permissions tab. The setting to switch on there is Owner access, which Anthropic announced in beta on October 20, 2026, and which applies to members with their role set to Custom.